The SPC (statistical process control) drift check in the root-cause-capa skill of Claude for Manufacturing cannot run without measured values. Two situations rule it out: the nonconformance report (NCR) has no measurements, or it carries this flag:

```
is_subjective: true
```

In either case the skill tells Claude to skip the check and say why. Substituting a qualitative impression for the drift analysis is not allowed.